In a monorepo, the mobile group keeps its own Claude Code instructions for releasing an app next to its code, while the repository root has a skill with the same name. Diego, who works across both, has been renaming skills by hand to avoid collisions.

Claude Code 2.1.178 (June 15, 2026) made that unnecessary. Skills placed in nested `.claude/skills` directories began loading when Claude Code works on files in those locations. When a nested skill's name clashes with another, the nested one appears as `<dir>:<name>`, so both stay available.

For Diego, the mobile group's skill can stay in the `.claude/skills` folder inside its own directory. It loads while he works on files there, and on a clash he finds it under the directory-prefixed name while the other skill keeps its place.